# Extracting obligations and dates from a purchase agreement

The integration-management skill, part of the corporate-legal plugin in Anthropic's claude-for-legal repository, builds a tracker for the legal side of post-closing M&A integration. A full purchase agreement (PA) gives it the most complete result. Two parts of the agreement, the Required Consents schedule and the section on post-closing covenants, are treated as authoritative for hard deadlines and legal obligations. Alongside those, the skill has Claude read the survival periods, escrow terms and earn-out provisions.

Extraction during `--init` falls into three groups. The first is consents. A Required Consent is one named in the PA's schedule, and each is recorded with its counterparty, its contract type and its contractual deadline. The entry is marked `required_consent: true` and has `pa_deadline` filled in.

Post-closing obligations form the second group. Every obligation becomes a workplan item, placed in whichever phase (Day 1, 30, 90 or 180) fits its deadline, and its `deadline_basis` field is set to `pa-obligation`.

Key dates make up the third group, and they go into this block of the tracker:

```yaml
pa_dates:
  required_consents_deadline: "[YYYY-MM-DD — extract from PA]"
  rep_survival_expires: "[YYYY-MM-DD]"
  escrow_release: "[YYYY-MM-DD or null]"
  earnout_milestones:
    - description: "[milestone]"
      measurement_date: "[YYYY-MM-DD]"
      payment_date: "[YYYY-MM-DD]"
      owner: "finance"   # always finance — legal tracks date only
```

The Required Consents deadline and escrow release dates are taken from the PA. Earn-out measurement and payment dates are added under `earnout_milestones`, where the owner is always "finance".

Survival of representations and warranties needs extra care. According to the skill, general, fundamental and tax reps typically survive for different periods, so Claude is told to pull each period the PA defines and record it separately. The instruction ends, "Do not assume a default."